**When to use a workflow with Claude**

A workflow is a series of calls to Claude that solves a specific problem through predetermined steps, and it is the right choice in two situations. The first is when you can picture the exact flow or steps that Claude should go through to solve the problem. The second is when your app's UX (user experience) constrains users to a set of tasks. Either condition points toward a workflow.